Before writing any code, Hana sketched a long `if`/`elsif` chain for her Ruby library assistant: if the question contains "overdue", call one function, and if it contains "renew", call another. The Ruby client in the Model Context Protocol (MCP) "Build an MCP client" tutorial makes that keyword matching unnecessary, because the choice of tool is left to Claude.

When a user submits a query, the client first gets the list of available tools from the MCP server. It maps each one to Anthropic's tool format, with `name`, `description` and `input_schema`. The query then goes to Claude together with those tool descriptions, and Claude decides which tools to use, if any. Some queries need no tool at all, and in that case Claude answers directly. Hana's work shifts from routing rules to connecting the client to a server that offers the right tools.